Amara is writing an inventory script for a media company. Her config file lists each Google Cloud project by its project ID, and she plans to drop those values into a URL to read the key and bucket settings for Claude on Google Cloud's Agent Platform.

Those values are the wrong identifier. In the Claude API's beta endpoint Get Google-Managed Project Data Controls, the path parameter `project_number` takes the Google Cloud project's number, such as `123456789012`, and not its project ID. She adds a column of project numbers to her config and builds the request from it:

```http
GET /v1/organizations/providers/google/projects/123456789012/data_controls
anthropic-beta: google-managed-data-controls-2026-09-01
```

The parameter is a string even though it holds digits. The call also requires that her organization has proved it owns the project.